**Who leads MCP's move to a single transport model**

One transport model with standard HTTP practice layered on top is a goal that the Model Context Protocol (MCP) Core Maintainers set in the roadmap update of 2026-11-16, at a time when SDKs maintain two transport pipelines. Nick Cooper and Kurtis Van Gent are the Core Maintainers in charge, and interested contributors can reach them on Discord. The goal defines the roadmap's second priority area, HTTP-Native Transport Unification and Hardening. Roadmap priorities may still shift.